**We're on Enterprise and I noticed something odd: my Cowork tasks in the Chrome side panel begin in "Automatically approve," but in Claude Desktop they begin in "Manually approve." Is that a bug?**

That's expected behavior on Enterprise plans. New Claude Cowork tasks created anywhere outside the Cowork side panel in Chrome still start in "Manually approve." Inside that side panel, new tasks already start in "Automatically approve." The organization setting **Start new tasks in "Automatically approve" mode**, under Organization settings > Capabilities, applies to the Chrome side panel now, so turning it off keeps "Manually approve" as the default there. You can also change modes yourself within any session.